**Q: When I list threads for a Bedrock Managed Agents session, is the newest one first? I want to grab the main thread without sorting.**

The newest thread doesn't come first; the main one does. List Session Threads, an endpoint of the beta Managed Agents API on Amazon Bedrock, returns a `data` array of `BetaManagedAgentsBedrockSessionThread` objects in a defined order. The session's primary thread leads, and the child threads follow in spawn order, which is the order in which they were started.

So for a request to `GET /anthropic/v1/sessions/{session_id}/threads` sent without a `page` cursor, the first element of `data` is the primary thread, and you don't need to sort anything to find it. If the response includes `next_page`, more threads are waiting on later pages.